**The `thinking` block a prefix check test depends on**

A `thinking` block holds Claude's reasoning, and it is what the Claude API's prefix check validates against the content before it. A session with no such blocks proves nothing. With adaptive thinking, `claude-opus-5-6` can skip thinking on an easy prompt or on a given turn, so choose prompts that make it think and assert on the first response. In Python, where `response` comes from `client.beta.messages.create`:

```python
thinking_blocks = sum(block.type == "thinking" for block in response.content)
assert thinking_blocks > 0
```